`<case>.json` is the file in each Anthropic SDK shared accumulator fixture that holds the expected accumulated message, written in non-streaming shape. After the streaming accumulator has folded the stream's events into a message, tests compare that actual result with `<case>.json`. The assertion is that the expected message is a deep subset of the accumulated one.